A developer investigating failed Cowork tasks can see from the company's telemetry that a tool call went wrong, but not which shell command ran or what the failure message said. She has been asking coworkers for screenshots.

The `toolDetails` content capture category in Cowork monitoring (Team and Enterprise plans) covers what she is missing. Content capture controls which content exported OpenTelemetry events carry, and `toolDetails` covers three things:

* The arguments a tool was called with, in `tool_input` and `tool_parameters`, such as shell commands, file paths, URLs, and search patterns.
* The text of a failed tool's error message, in `error` on the tool result event.
* The rule name from the Auto mode classifier, which can block a call, in `classifier_category` on the `tool_decision` event. Claude Desktop 3.1623.0 and later send this attribute.

Without `toolDetails`, `tool_parameters` on `tool_decision` events can be absent.